**Marketplace and organization plugins as a way around scan changes**

A plugin from your organization's marketplace or your organization plugins directory is how an administrator of Claude Desktop on third-party (3P) gives users a skill that depends on characters that skill scanning would change, such as Windows line endings or curly quotes. Claude Desktop doesn't scan these plugins and doesn't change their files. Because no scan takes place, review the skill's files yourself before you deliver the plugin to users.